Some agents built with the Python Agent SDK should refuse a tool call whenever it would otherwise produce a permission prompt. The permission mode for that behavior is `"dontAsk"`:

```python
from claude_agent_sdk import ClaudeAgentOptions

options = ClaudeAgentOptions(permission_mode="dontAsk")
```

A different need is to have actions like shell commands and network requests reviewed by a model classifier. That review is what the mode `"auto"` provides. Both strings are members of the SDK's `PermissionMode` type, which has six values in total.